**Worked Example: Five Questions Through the GitKraken Plugin for Claude**

Consider a developer who has installed the GitKraken plugin from the Claude plugin marketplace and wants to catch up on a project. The plugin was built by the team responsible for GitKraken Desktop, GitLens and the GitKraken CLI, which the plugin's listing describes as "trusted by over 50 million developers." It runs on the GitKraken MCP server, the component that powers the plugin's access to cross-platform Git data. The listing says this access lets a user query project status, review history and track work items without switching tools. The developer can cover all three activities with the listing's example prompts.

*Tracking work items.* The developer begins by finding out which tasks are theirs and types, "Show me issues assigned to me".

*Querying project status.* Next comes the state of proposed changes. "Show me pull requests in progress" asks for work under way, while "What's the status of my open pull requests across all repos?" limits the question to the developer's own open pull requests and widens it to all repositories.

*Reviewing history.* To see what has changed lately, the developer asks, "Summarize recent commits on the main branch". With a particular file in view, a second history question is available: "Who last modified this file?"

All five questions go to Claude in plain language. Each concerns the developer's repositories or project management data, which is the use that the listing describes once the GitKraken plugin is installed.